**The webhook secret in the Zoom plugin for Claude**

The Zoom plugin is a partner-built Claude plugin kept in the anthropics/knowledge-work-plugins repository on GitHub, under `partner-built/zoom-plugin`. It helps with planning, building and debugging Zoom integrations. Its webhooks skill includes a reference file, `skills/webhooks/references/environment-variables.md`, that lists the standard keys for a project's `.env` file, the file that holds environment variables for an application.

One key in that list is marked as required: `ZOOM_WEBHOOK_SECRET`. Its purpose is HMAC signature verification for webhook payloads. HMAC stands for hash-based message authentication code, a signature computed with a shared secret, and a payload is the body of data that a webhook delivers.

The value comes from Zoom Marketplace. The reference gives the path as Zoom Marketplace -> Event Subscriptions -> Secret Token, so the Secret Token shown under Event Subscriptions is what the variable holds. An entry in `.env` has this shape, with a placeholder standing in for the real token:

```bash
ZOOM_WEBHOOK_SECRET=your_secret_token
```

The reference also says where the value may be kept. Its note reads: "Keep webhook secret in server-side secret storage only." The word "only" makes server-side secret storage the single recommended place for the token once it has been copied out of Marketplace.